The reg-gap-analysis skill of the ai-governance-legal plugin, in Anthropic's anthropics/claude-for-legal repository, ends with a remediation plan. That plan has four groups: must-do, should-do, already compliant, and accepted gaps. Once the gaps between an AI regulation and the company's governance posture have been prioritized into those groups, the skill tells Claude to save the plan as a dated markdown document for the file.